Bigdata.com's content, as its Claude marketplace listing describes it, includes 10-K, 10-Q and 8-K filings plus filings from 50+ countries. The 10-K, 10-Q and 8-K are SEC forms for annual, quarterly and current reports. The listing also names earnings call transcripts, broker research, 30+ years of fundamentals, and sentiment signals as part of what Bigdata.com draws on.